A PhD-level advisor and thought partner is how experts at Bristol Myers Squibb had come to treat Claude, by Anthropic's account in the case study "Speeding up new medicine discovery." Anthropic placed this within a pattern: with every new model generation, the pharmaceutical company handed Claude a broader range of work. The model named for the advisor role was Claude Opus.